**Get Cost By Dimension on Google Cloud (Anthropic managed)**

Get Cost By Dimension, a beta endpoint that reports cost in USD across a date range, is called on Google Cloud (Anthropic managed) at the host `claude.googleapis.com`. The URL contains the Google Cloud project, the `global` location and `claudeOrganization/invoke`, followed by the path `/v1/organizations/analytics/cost`. The bearer token is a gcloud application-default access token.

```bash
curl -G https://claude.googleapis.com/v1/projects/$ANTHROPIC_GOOGLE_CLOUD_PROJECT/locations/global/claudeOrganization/invoke/v1/organizations/analytics/cost \
    -H 'anthropic-version: 2026-10-21' \
    -H 'anthropic-beta: analytics-usage-cost-2026-08-24' \
    -H "Authorization: Bearer $(gcloud auth application-default print-access-token)" \
    -d 'starting_at=2026-09-01T00:00:00Z'
```